A gym's class scheduling bot gives each membership tier its own list of tools but uses one long, identical system prompt for everybody. The developer expected all tiers to share the saved work on that prompt, and they do not.

Prompt caching in the Claude Messages API builds its prefix in a fixed order: `tools`, then `system`, then `messages`. The order is a hierarchy: `system` builds on `tools`, and `messages` builds on both. A cache entry is a cumulative hash of everything up to the block marked with `cache_control`, so an entry ending in the system prompt also covers the tool definitions. Different tool lists therefore give different hashes, even with matching system text.

For the tiers to share an entry, the bot sends the same tool definitions to all of them, places `cache_control` on the last unchanging system block, and states the member's tier afterward in `messages`.